**Claude Desktop and access to local folders**

The Claude Desktop app is the link between a Claude task and the files on a user's computer. Claude's reach is limited to the folders the user has connected, and it works within the permissions the user has set. A task that runs in the cloud still reads and writes those local files through Claude Desktop. Two conditions follow for a task that organizes local files: it must be started from the desktop app, and the app must stay open.